Users in third-party (3P) deployments who repeated the same steps often could, from Claude Desktop v20.10192.0 on 2026-12-29, get an offer from Claude to make those steps a skill. Plugin suggestions changed too: the reply paused for as long as ten minutes until the user chose Add or Not now, and an added plugin's skills were then usable in that reply. The skill offer did not appear where `skillCreationEnabled` was `false`.